While drafting a design note for a bike-rental app, an engineer reached two blanks about the uploaded instruction folder that formats the monthly fleet report. Is this capability still experimental, and how does the platform treat the uploaded material?

The folder is a custom Agent Skill, a package of instructions, scripts, and resources that Claude uses through the Messages API. For the first blank, Agent Skills on the API has stable status, so it is not a beta feature.

For the second, Agent Skills is not eligible for zero data retention, abbreviated ZDR. Skill data is retained according to the standard policy. Stability and ZDR eligibility are separate properties, and the note should record both: stable, and not ZDR-eligible. Requests still name the Skill in `container` and include the code execution tool in `tools`.